The attendee join flow in the Zoom plugin's iOS Join/Start Pattern, an example for Zoom's Meeting SDK in the anthropics/knowledge-work-plugins repository, has four ordered steps. First, the app requests a short-lived signature from its backend. Second, it initializes and authenticates the SDK and verifies that the callback reported success. Third, it calls join with the meeting number, passcode and display name. Fourth, it observes meeting status and the user and video delegate events.